"They discuss security and safety implications in every meeting. As the largest cybersecurity company, that's a big deal for us." The "they" in that remark is Anthropic, which the speaker felt put far more priority on safety and security than other LLMs did. The words come from Gunjan Patel, Director of Engineering at Palo Alto Networks, explaining in a customer case study why his team selected Claude on Google Cloud.